**Running Postgres as a transcript store in production**

A table that never shrinks and a connection pool that must keep up with concurrent sessions are two concerns when Postgres holds Claude Agent SDK transcripts. Rows keep accumulating until a retention job such as `DELETE WHERE created_at < ...` removes the old ones. For connections, match the size of the `pg.Pool` to expected concurrent sessions and keep it apart from request handlers that hold connections. Both steps come before production use of the TypeScript reference Postgres `SessionStore` adapter.